Changing a specified error code can disrupt clients, but the move of the Model Context Protocol (MCP) resource-not-found code from `-32002` to `-32602` was expected to disturb them very little. SDKs disagreed on the code, so robust clients either recognized multiple values already or made no distinction between errors at all. That judgment of minimal practical impact comes from SEP-2164, "Standardize Resource Not Found Error Code", which was created on 2026-01-28 and reached Final status.